**Stored `thinking` text must come back intact**

A `thinking` block replayed to the Claude API with truncated or re-wrapped text is a modified thinking block, and that is its own 400 error. Two neighboring paths also belong in a preserved thinking review for models such as Claude Fable 5.1 and Claude Mythos 5.1: code that reorders thinking blocks, and code that retries a 400 by stripping them without recording that it did so.